A Claude Code mod that waits with `$.clock.sleep`, `after` or `every` can be tested by moving time forward: `advance(ms)` resolves each of those waits as the clock crosses it. The clock comes from `mock.clock(on)`, which answers `$.clock`. Two sibling functions cover other nouns, with `mock.store(on, entries)` answering `$.store` and `mock.env(on, variables)` answering `$.env`. All three serve their answers from memory, standing in for the world beneath the mod, and together they belong to the testing kit's `mock`.